Claude Haiku 5.5 and Claude Haiku 4.5 treat past thinking differently in a multi-turn Messages API conversation. Claude Haiku 4.5 holds on to the thinking blocks of the latest turn only. Claude Haiku 5.5 keeps the thinking blocks of earlier turns in context too, and those blocks add input tokens. A developer who wants the older blocks gone uses thinking block clearing.